The baseline run in the Claude Cookbook's context engineering notebook (published March 20, 2026) was a research agent started with no context-management configuration, meaning no compaction, tool-result clearing or memory. Over five turns it read eight documents, recorded two notes, and produced a final answer. API usage reported 335,279 tokens of context at the end. That total stayed within a 1M-token context window, the size that Claude Sonnet 4.6 and Claude Opus 4.6 provide, so the agent never hit a hard limit.